Dmitri has five short reports from Haiku subagents about an insurance claim and needs one call that turns them into a verdict his code can read. The Claude Cookbook's "Cost Optimization on the Claude API" (August 9, 2026) does this with one Messages API call to Sonnet through Anthropic's Python SDK:

```python
r = client.messages.create(
    model=SONNET,
    max_tokens=2048,
    thinking={"type": "adaptive"},
    output_config={"effort": "medium"},
    system=RULE_CARD,
    tools=terminal_tools,
    messages=[{
        "role": "user",
        "content": f"Claim {claim['id']}: {claim['summary']}\n\nFindings:\n"
        + "\n".join(facts),
    }],
)
verdict = next((TERMINAL[b.name] for b in r.content if b.type == "tool_use"), "NONE")
```

`SONNET` names the model, `RULE_CARD` is the condensed decision rules, and `facts` holds the subagent reports. `terminal_tools` contains only the case-ending actions, and `TERMINAL` maps each of their names to a verdict. The last line takes the first `tool_use` block and falls back to `"NONE"` when Sonnet calls no tool. The call sets no `tool_choice`, because forcing a tool call suppresses the thinking pass.